**Customer-paid requests stop when the app owner hits its tier cap**

Claude API usage charged to a linked customer adds nothing to the monthly spend cap of the app owner's usage tier, yet that cap can still block it. After the owner's organization reaches the cap, every request from it is refused, whether the owner or a customer would have paid. Apps that use Linked billing (Claude Platform OAuth, beta) see this refusal as `enforced_spend_limit_reached`.